"Match models to stages" is a best practice from the Kepler team, reported in Anthropic's April 30, 2026 article on the financial research startup. It recommends Claude Opus for complex reasoning and Claude Sonnet for constrained, high-throughput tasks. The team's reason is that running everything on one model leaves either quality or cost on the table. In Kepler's own multi-stage pipeline, the versions were Opus 4.7, for work such as decomposing intent and resolving ambiguity, and Sonnet 4.6, for the more constrained stages.